**`disableRemoteControl` in HIPAA managed settings**

`disableRemoteControl` is a Claude Code managed settings key that has to be removed, if it is set to `true`, before Remote Control is allowed under the unified HIPAA configuration on Claude Enterprise. The `settings-hipaa.json` example sets it that way:

```json
"disableRemoteControl": true
```

An administrator deletes the key from managed settings, and also from server-managed settings if it was copied there. When setup is finished, developers must restart Claude Code so that it picks up the changes.